The Open Agent Safety Platform is an open software platform and reference system design from NVIDIA, intended to strengthen AI security. NVIDIA announced it on September 28, 2026. In a post published that same day, Anthropic said it had collaborated with NVIDIA to bring additional layers of security and control to the agent stack.